**Q: I'm nervous about an AI changing my files unannounced. Can Claude Code be made to check with me first?**

Yes, Manual mode does that. It is one of Claude Code's permission modes, the options that govern what Claude may do without your approval. In Manual mode, Claude asks for your explicit permission before it edits a file, and it also asks before it runs a shell command. That gives you the chance to approve each of those actions before it happens. Don't assume a new session opens in Manual, since the starting mode depends on your Claude Code version and settings. You can configure permission behavior in your settings file.